# How to Diagnose Failing MCP Calls in a Claude Skill

Many Claude skills direct Claude to call tools on an MCP server, the connection to an outside service such as Notion, Figma or Linear. When the skill loads but those calls fail, Anthropic's "The Complete Guide to Building Skills for Claude" gives a four-step checklist.

**Step 1: Confirm that the server is connected.** In Claude.ai, open Settings > Extensions > [Your Service]. The entry should show "Connected" status.

**Step 2: Review authentication.** Three items need attention:

- API keys must be valid and not expired.
- The proper permissions or scopes must have been granted.
- OAuth tokens must be refreshed.

**Step 3: Take the skill out of the test.** Ask Claude to call the MCP directly, without the skill. The guide's sample request is:

```text
Use [Service] MCP to fetch my projects
```

A failure here means that the issue lies with the MCP and not with the skill.

**Step 4: Verify the tool names.** Compare every tool name that the skill references with the MCP server's documentation. Tool names are case-sensitive, so the capitalization has to match as well as the spelling. An instruction such as the following one, taken from the guide's customer onboarding example, depends on the server offering a tool under exactly that name:

```markdown
Call MCP tool: `create_customer`
```

The first three steps examine the connection, its credentials and its behavior without the skill, while the last one checks the skill's own text against the documentation.